**Requesting an Excel workbook from Claude in Python**

Asking Claude for a spreadsheet through its Excel skill takes one request that combines a prompt, a skill list, the code execution tool and three betas. The Claude Cookbook notebook "Claude Skills for financial applications" (October 15, 2025) sends this combination through the beta namespace of the Anthropic Python SDK, using `client.beta.messages.create`:

```python
skills = [{"type": "anthropic", "skill_id": "xlsx", "version": "latest"}]
prompt = "Create a financial dashboard Excel workbook with 2 sheets."

response = client.beta.messages.create(
    model="claude-sonnet-5-5",
    max_tokens=4096,
    container={"skills": skills},
    tools=[{"type": "code_execution_20250825", "name": "code_execution"}],
    messages=[{"role": "user", "content": prompt}],
    betas=["code-execution-2025-08-25", "files-api-2025-04-14", "skills-2025-10-02"],
)
```